**Troubleshooting: "No matplotlib code found in the response."**

*Applies to:* the Python notebook of the Claude Cookbook recipe "Using Haiku as a sub-agent" (published March 13, 2024), in which Claude Opus 5.5 (`claude-opus-5-5`) answers a question about Apple's net sales and supplies matplotlib code for a graph.

*Symptom.* The written analysis prints, the message above follows it, and no graph appears.

*Where the message comes from.* The notebook guards execution with a check on the extracted code:

```python
matplotlib_code, non_code_response = extract_code_and_response(generated_response)
print(non_code_response)
if matplotlib_code:
    exec(matplotlib_code)
else:
    print("No matplotlib code found in the response.")
```

Here `generated_response` is the text of the model's reply, and `extract_code_and_response` is the recipe's own helper for separating code from prose. The prompt tells Claude to put its code inside `<code>` tags, and the helper searches for `<code>` and `</code>`. It hands back code only when it finds both. With either tag absent, the code value is `None` and the entire reply, stripped of surrounding whitespace, becomes the non-code text. The `else` branch then prints the message.

*A known case.* The recipe's own sample run ended this way. The request to Claude Opus 5.5 set `max_tokens=4096`, and the response stopped partway through a table of product category figures, before any `<code>` block had appeared. No graph was produced.

*What to check.* Read the end of the printed text to see whether it breaks off early, and look for each of the two tags. An opening tag alone is not enough.

*Caution.* When code is found, this snippet runs it with `exec`, which the recipe uses only as a demonstration. Production code should run model-generated code in a sandboxed environment.